**Does Claude Code cache our Enterprise Admin Console settings on developers' machines? If so, are our gateway details and collector headers sitting in that cache?**

Claude Code does keep a stored copy of your organization's settings, in its configuration directory on the developer's computer. That directory is `~/.claude` by default. The copy leaves out your connection, and it leaves out your OpenTelemetry collector's address and headers.

Two related things live elsewhere. Sign-ins go in Claude Code's credential store. A separate record in `~/.claude.json` notes where your connection sent requests, such as a gateway's host, along with your organization's ID and no credentials.